A biotech company divides its staff into custom roles, and only the "Genomics" role had the standalone Claude Science app. After the move to Claude Science in Claude, both the genomics scientists and a data engineering team that never had the app need to reach lab servers over SSH. Their admin, Rafael, sees that the organization's **SSH** setting carried over and assumes he is finished.

A role-level step remains. An organization that uses custom roles and had the standalone app turned on must turn on **Connect to SSH hosts** for every role that needs SSH. That includes roles that didn't have the app, so Rafael enables it for the data engineering role as well as for Genomics. This applies where SSH is available. Members then connect each machine again, and **Remote Control**, a separate setting, can stay off.